**Q: So `quickdesign spy add` said it succeeded, but `ad_count` is 0. That proves the brand isn't running any Meta ads, doesn't it?**

Not on its own, because a zero count after a successful add to QuickDesign's Spy Brands competitor ad library has two possible causes. One is the cause you suspect: the brand has no active Meta ads, so the brand row is fine and there is nothing to scrape. The QuickDesign skill says this is common for premium or editorial brands like Aimé Leon Dore. The other is that the initial scrape silently failed or timed out. The backend's `fetchEnrichAndSaveBrandAds()` call, which runs inside the add, can return empty even when ads exist, most often because of a 504 on the Playwright fallback path.